Feature support in the Claude Message Batches API, which handles Messages API requests asynchronously, covers most of the Messages API: vision, tools and caching are among the features that work. The exclusions fall into two groups. A batch request can't set `stream`, `speed`, `fallbacks` or `max_tokens: 0`, and this holds even where a builder in the Anthropic Java SDK has a method for the setting. A batch request also can't use async tools, which means the wait tool or `status` on a `tool_result`.